To let people register for or log in to your website, app, or connector with the Claude account they already have, use signing in with Claude, a beta feature available since December 16, 2026. No access request is needed to start. The sequence is to create an app in the Claude Console, try it with at most 10 test users, and publish it so it can be reviewed.